Ninety seconds of wall-clock time is the allowance for a single Python cell when Claude uses programmatic tool calling, meaning sandboxed code that calls other tools in a Claude API request. An application watching for slow cells should inspect ordinary code execution results, because that is the form in which the overrun is returned. The result's `return_code` will be something other than zero, and its output will include the status message `detection_timeout`.